**New to federation rules in Terraform. How do I get one rule working in three workspaces?**

The Anthropic Terraform provider builds the coverage up piece by piece. The `workspace_id` on the `anthropic_federation_rule` itself enables the rule in one workspace. Each `anthropic_federation_rule_workspace` resource enables it in one more, so three workspaces means the rule's own `workspace_id` plus two of those resources.

Check `applies_to_all_workspaces` too. While it's `true`, the rule is enabled in every workspace, regardless of what its `workspace_ids` list contains. Adding or destroying an `anthropic_federation_rule_workspace` in that state only edits the list and doesn't change where the rule is enabled. The list determines coverage only after `applies_to_all_workspaces` is `false`.